A ticketing integration at a hotel chain opens a follow-up task whenever an employee records a statement about a security setting on Claude. The developer has been assigning those tasks by asking around for who did it and when.

The Security posture activity in the Compliance API Activity Feed already answers both questions. When `action` is `attested` and `actor` has the type `user_actor`, the actor is the person who attested, meaning the one who recorded the statement about the security control:

```json
{
  "created_at": "2026-10-20T15:04:00.220114Z",
  "actor": {
    "type": "user_actor",
    "email_address": "priya@example.com",
    "user_id": "user_01WxYzAbCdEfGhJkMnPqRsTu",
    "ip_address": "192.0.2.34",
    "user_agent": "Mozilla/5.0..."
  },
  "action": "attested"
}
```

`user_id` and `email_address` identify the person, so the task can be routed by either one. The example actor also shows `ip_address` and `user_agent`. In this case, `created_at` gives the time at which the person attested.